Values in `inference_headers`, the Claude Office add-in key that adds extra HTTP headers to gateway requests, are treated as opaque by the add-in. Some header names are reserved, however, and are silently dropped: `Authorization`, `x-api-key`, `Content-Type`, `Host`, `Content-Length`, `User-Agent`, `Cookie`, and any header matching `anthropic-*`, `x-amz-*` or `x-goog-*`. These are reserved because they carry the add-in's own authentication and protocol negotiation.